**The three outcomes of a code execution result in the Claude Messages API**

The Claude Messages API (`POST /v1/messages`) is stateless, so a multi-turn request supplies the earlier turns in its `messages` array. One content block that can be sent back in a user message is `code_execution_tool_result`, which records the outcome of the code execution tool. The block has a `tool_use_id` string, an optional `cache_control`, and a `content` object. That object takes one of three types.

The first type, `code_execution_result`, is the readable form. It has `stdout` and `stderr` strings, a numeric `return_code`, and its own `content` array of `code_execution_output` items. Each item carries a `file_id`.

```json
{
  "type": "code_execution_tool_result",
  "tool_use_id": "srvtoolu_example1",
  "content": {
    "type": "code_execution_result",
    "stdout": "42\n",
    "stderr": "",
    "return_code": 0,
    "content": [{"type": "code_execution_output", "file_id": "FILE_ID"}]
  }
}
```

The second type, `encrypted_code_execution_result`, holds the output and exit code of Python code that Claude ran with the code execution tool, and it is sent back in a later request. Only standard output is in encrypted form: the object has `encrypted_stdout` where the plain form has `stdout`. Its `stderr`, `return_code` and `content` array of `code_execution_output` items have the same shape as in the plain form.

The third type, `code_execution_tool_result_error`, carries an `error_code` in place of output fields. Four values are defined: `invalid_tool_input`, `unavailable`, `too_many_requests` and `execution_time_exceeded`.

The word `content` appears at two levels. On the outer block it is a single object, while inside either result object it is an array of file references.